**Timeline: The Life of a Credential in a Claude Tag Bundle**

A credential held by a Claude Tag Bundle lets sessions that use the Bundle reach particular hosts and paths. In Anthropic's beta organization API, it passes through these stages.

**Creation.** `POST /v1/organizations/claude_tag/bundles/{bundle_id}/credentials` stores the credential. The secret is not tried against the service, and no response returns it. If the request times out or fails with a 5xx, it can be sent again, and a 409 then means the credential had been stored.

**Use.** Sessions that use the Bundle can reach the credential's hosts and paths with any HTTP method, and Claude Tag adds the credential to those requests. In an Anthropic-hosted environment, this does not apply to Claude's fetch tool or to API requests and Git operations on GitHub.

**Inspection.** List Bundle Credentials, a GET on the creation path, shows the Bundle's credentials newest first by `created_at`. Get Bundle Credential adds `/{credential_id}` to that path and shows one. Secrets appear in neither.

**Revision.** Update Bundle Credential is a POST to the credential's path. The secret must be included in two cases: when the update lets the credential match requests that it did not match before, and when it changes a setting in `auth`.

**Deletion.** `DELETE /v1/organizations/claude_tag/bundles/{bundle_id}/credentials/{credential_id}` removes the credential along with the host access that it gave. Claude Tag stops sending it within about a minute, and the deletion cannot be undone.

**Afterward.** The deletion does not revoke the secret at the service.